**Claude's Google Workspace connectors: what each one covers**

A connector links Claude to an outside service so that Claude can work with its data during a chat. The Google Workspace connectors (Gmail, Google Calendar, and Google Drive) let a person search and send email, manage a calendar, work with documents, and save files without leaving the conversation. All users on Claude and Claude Desktop can use them. On Team and Enterprise plans, an Owner or Primary Owner must enable them for the organization before individual users can authenticate.

*Gmail.* Claude searches and reads mail from natural language queries, drafts messages, and sends, replies to, and forwards them. It also manages labels and threads and lists saved drafts. Email metadata is accessible, including metadata about attachments, but attachment content is not.

*Google Calendar.* Claude views events and calendars, including shared calendars the user can access. It creates, updates, and deletes events, sets up recurring meetings, finds mutual availability across attendees, manages attendee lists, and answers invitations with accept, decline, or tentative.

*Google Drive.* On the reading side, Claude searches for and retrieves Google Docs and reads Sheets, Slides, PDFs, images, and MS Office files. It can look up file metadata and preview a file without searching first, view file permissions, and list recent changes to the Drive. Reading extracts text content only, so images embedded in documents are not processed.

*Google Docs, Google Sheets, and Google Slides.* These three connectors are separate from the Drive connector. They create new files and edit files live in a pane beside the chat, where the user and Claude can work in the same file simultaneously. In Google Docs, Claude can also read and work with comments and suggestions. Searching, uploading, and sharing files remain the Drive connector's job.